**Authentication inputs of the Claude Code Base Action**

The Claude Code Base Action (anthropics/claude-code-base-action), a GitHub Action that runs Claude Code, can authenticate with an Anthropic API key or with a Claude Code OAuth token instead. The key is passed through the `anthropic_api_key` input and the token through `claude_code_oauth_token`. In the README's examples both values come from GitHub Actions secrets, named `ANTHROPIC_API_KEY` and `CLAUDE_CODE_OAUTH_TOKEN`. A step that uses the API key looks like this:

```yaml
- name: Run Claude Code with direct prompt
  uses: anthropics/claude-code-base-action@beta
  with:
    prompt: "Your prompt here"
    anthropic_api_key: ${{ secrets.ANTHROPIC_API_KEY }}
```